SEP-2106, a Final Model Context Protocol (MCP) proposal created on 2026-01-06, loosens the restrictions on three tool fields: `inputSchema`, which describes a tool's arguments; `outputSchema`, which describes what the tool returns; and `structuredContent`, the structured value in a tool result. Its aim is to let MCP servers use the expressiveness of JSON Schema 2020-12 while remaining backward compatible with existing implementations. The proposal is a historical record of the accepted design, and the current MCP specification and changelog hold the authoritative requirements.